A content writer at a nonprofit keeps a mental list of things to look for in each donor newsletter, and her teammates can't see it. She assumes that testing is only for programmers.

Anthropic's Education Report "How people check Claude's work" recommends building tests for the work products a person creates most often, and says the idea transfers to any field. It is the first tool in the report's discernment toolkit, a set of practices for validating Claude's work. A content writer can create rubrics for voice, tone, and format. A lawyer can define policies and rules for checking generated contract language.

The writer can iterate with Claude to turn her list into such a validation test, packaged as a reusable skill that can be shared with colleagues. The report includes a sample prompt for creating that skill.